**As I understand it, a court filing drafted with the Claude legal-clinic plugin goes through a supervisor no matter how the professor configured things. Correct?**

Correct. The `/legal-clinic:draft` skill in Anthropic's claude-for-legal repository treats filing a document with a court or agency as a consequential action. The gate on that action is the supervision workflow under `## Supervision style` in this file:

```
~/.claude/plugins/config/claude-for-legal/legal-clinic/CLAUDE.md
```

Reinforcing the gate is the Part 0 role check, which confirms that a licensed supervising attorney owns the clinic setup. Whichever supervision style the clinic picked, the skill says court filings always route through supervision before filing.